An organization that set up a tunnel to its private MCP servers during Anthropic's research preview will find that the tunnel still works after general availability. It should not expect that tunnel to be carried over on its own, because the Claude changelog states: "Research preview tunnels keep working but do not move over automatically." The statement concerns MCP tunnels, now generally available on Claude Enterprise.